**Hooks in a Claude Code skill's frontmatter**

A skill's frontmatter can define a hook, and such a hook stays out of the `/hooks` list of active hook configurations until the skill has been invoked in the current Claude Code session. Either you or Claude can do the invoking. Invoke the skill yourself or ask Claude to, then run `/hooks` a second time. A hook that remains missing afterward has some other cause, such as frontmatter that didn't parse or one of the limits on skill hooks.